Changing Claude models partway through a chat costs more, since every model keeps a separate prompt cache and the new model has to process the whole conversation again. Prompt caching is what allows Claude to reuse earlier parts of a conversation rather than working through them afresh on each message. Preserving that cache is why a chat generally remains on one model after the selection is made by Auto, Anthropic's model router for Claude Enterprise.